A mobile developer has the monitoring stack running on her machine and has seen Claude Code print metrics to the terminal. Now she wants those numbers to reach the dashboards instead.

Kashyap Coimbatore Murali's Claude Code ROI guide sends metrics to Prometheus by switching Claude Code to the OTLP exporter, using gRPC and a local endpoint. The variables are set before starting `claude`:

```bash
# Enable telemetry
export CLAUDE_CODE_ENABLE_TELEMETRY=1

# Configure OTLP exporter  
export OTEL_METRICS_EXPORTER=otlp
export OTEL_EXPORTER_OTLP_PROTOCOL=grpc
export OTEL_EXPORTER_OTLP_ENDPOINT=http://localhost:4317

# Optional: Set authentication if required
# export OTEL_EXPORTER_OTLP_HEADERS="Authorization=Bearer your-token"

# Run Claude Code
claude
```

The first variable enables telemetry, and the next three name the exporter, the protocol and the destination. The `OTEL_EXPORTER_OTLP_HEADERS` line is optional and stays commented out unless authentication is required; in that case she uncomments it and replaces `your-token` with her token.